Retention regardless of arrangement is the rule that lets Anthropic keep some Claude API data even from organizations with zero data retention (ZDR) or HIPAA arrangements. It applies where the law requires retention and where Anthropic's automated trust and safety systems have flagged the data. For a flagged chat or session, Anthropic may retain the inputs and outputs for up to 2 years.